`ComputerCursorPositionToolUseBlock` is the tool use block in the Claude Messages API for the computer toolset's `cursor_position` action, which gets the cursor's current (x, y) pixel coordinate. It has six fields. The `caller` field, of type `ToolUseCaller`, says which party invoked the tool call: the model directly, or a server tool on its behalf.

```text
type: "tool_use"
id: string                 pattern: ^[a-zA-Z0-9_-]+$
caller: ToolUseCaller
input: ComputerCursorPositionInput
name: "cursor_position"
toolset_name: "computer"
```